Any release of Claude Code may change or remove one of its experimental features, according to a warning that Anthropic published on November 12, 2026. The feature in question has Claude write JavaScript that makes several tool calls in one step. It is not active by default, and Claude Code uses it only after the user opts in. The beta that carries this warning is Code Mode.